# Test plan: structured outputs with a list of fallback models

Scope: a Claude API service that extracts JSON with structured outputs and sends a `fallbacks` list. That field enables server-side fallback (beta), in which another model retries a request that a safety classifier refused.

**Test 1: the format survives.** An entry with only `model` keeps the request's format.

**Test 2: what clears the format.** The answer depends on the beta, so run these entries under each header.

```json
{ "model": "<permitted fallback model>", "output_config": null }
{ "model": "<permitted fallback model>", "output_config": { "format": null } }
```

Under `server-side-fallback-2026-07-01`, expect both to clear the format. On that beta, `null` bypasses the request's value, and `output_config` merges field by field. Under `server-side-fallback-2026-06-01`, `null` on an entry counts as not set, but an entry's `output_config` replaces the entire object, so one without a `format` clears it.

**Test 3: serialization.** Inspect the outgoing body. The SDK omits unset fields. A client library that writes them as `null` would, on `2026-07-01`, reset effort, task budget, `thinking`, and `speed` to the model's defaults on every entry. A `null` `max_tokens` counts as not set.

**Test 4: no fallback at all.** The API checks the request against all named models up front, and it must be valid for each after settings resolve. It can still accept a schema that it can't enforce on one of them. That model and all later entries are then passed over, and the refusal comes back, so the service must handle it.

**Test 5: streaming.** A mid-stream refusal can leave incomplete JSON ahead of the `fallback` block. Assert that the parser reads the last `text` block.

**Test 6: `"default"`.** Expect a 400 error on `2026-06-01` and acceptance on `2026-07-01`.